Once an application is registered in Microsoft Entra, two values from its Overview page have to be entered in Claude for Government. The **Directory (tenant) ID** goes into **Tenant ID**, and the **Application (client) ID** goes into **Client ID**. The same form also asks for **Azure cloud**, **Access** and **Optional tools**, and it must be saved afterward. An administrator finds it on the Config page under **Integrations** by expanding the **Microsoft 365** card, which sets up the Microsoft 365 connector for Claude Desktop.